"Tool-agnostic" is the term that the finance plugin's CONNECTORS.md uses for plugins in Anthropic's knowledge-work-plugins GitHub repository. According to that file, it means that plugins describe workflows in terms of categories rather than specific products. The categories it gives as examples are data warehouse, chat and project tracker, and the list ends with "etc.", so it is not exhaustive. A workflow written this way refers to a chat tool or a data warehouse in general, leaving the particular product open.